**Calling Retrieve API Key with curl**

Retrieve API Key, part of Anthropic's Admin API, can be called from a shell with curl. Set `API_KEY_ID` to the ID of the key to look up and `ANTHROPIC_API_KEY` to an Admin API key, which is passed as a Bearer token in the `Authorization` header:

```bash
curl https://api.anthropic.com/v1/organizations/api_keys/$API_KEY_ID \
    -H 'anthropic-version: 2026-10-21' \
    -H "Authorization: Bearer $ANTHROPIC_API_KEY"
```

The response describes the key and never includes its secret value.